**Create External Storage request body**

The body of Create External Storage, the Claude API's beta method at `POST /v1/organizations/external_storage`, has one required parameter and two optional ones. `provider_config` is required and describes the bucket: an Amazon S3 bucket with `type: "aws"` or a Google Cloud Storage bucket with `type: "gcp"`. `display_name` and `user_profile_id` are optional. Requests send `anthropic-beta: efs-2026-10-01`.

```json
{
  "provider_config": {
    "type": "aws",
    "account_id": "111122223333",
    "bucket_name": "acme-safety-retention",
    "region": "us-east-1"
  },
  "display_name": "Acme bucket",
  "user_profile_id": "uprof_01SDCCSbTxrXDpWc1phhtcfK"
}
```